Ben is migrating 850 customer records from a spreadsheet into HubSpot for a furniture wholesaler. Sending them one at a time is slow, and he needs to be sure that none went missing.

HubSpot's CRM batch endpoints handle many records per call. The hubspot-api reference in Anthropic's claude-tag-plugins repository places them under `/crm/v3/objects/{type}/batch/` as five POSTs: `read`, `create`, `update`, `upsert` and `archive`. Each takes at most 100 inputs, so Ben splits his 850 rows into nine calls.

```
POST /crm/v3/objects/contacts/batch/create
{"inputs": [{"properties": {"email": "a@example.com"}}]}
```

Success or failure is per input rather than per call, so some rows in a batch can fail while others go through. Ben has to read `status` and `errors` in every response to find the rows that did not load.